**Is there a way to hook my Gmail account up to Claude, and what would it actually do for me?**

Yes. The Claude marketplace on claude.com lists a Gmail connector, which links Gmail to Claude. Its listing sums up the purpose in one line: "Draft replies, summarize threads, & search your inbox". Those are the three headline jobs. Claude can write a draft response to an email, condense a thread (a chain of related messages) into a summary, and look through your inbox for mail that you want to find. The marketplace page has an "Add to Claude" link for the connector.